`RUNBOOK.md` is the one file listed under the Operations heading of the `zoom-video-sdk-unity` skill, which belongs to the partner-built Zoom plugin for Claude. The skill describes it as a "5-minute preflight and debugging checklist." It is linked separately from the skill's "Start Here" reading list for Zoom Video SDK Unity apps.